**In planning someone said "just try caching and a smaller model" for our slow Claude API workflow. How do I vet that before building it?**

Ask two questions of each idea: does it fit this code, and what can it break? Caching's gain in seconds can be too small to see, and a smaller model can finish later, which shows up only in measurement. Either one can affect answers until an eval says otherwise.

Next, check where the time goes. Suppose most of a task is tool execution, queues or rate-limit retries. That time sits outside the model, where the suggested ideas may not reach, so you need a different lever aimed at that part. If the ideas do fit, time each one beside the current setup on the same tasks.